**Where the content policy enforcement pattern is the wrong tool**

The compiler-extractor-rule-engine pattern of Anthropic's content policy enforcement cookbook has a stated limit. In this pattern, from the claude-cookbooks repository, Claude compiles a written policy into rules and extracts typed fields from submissions, and a plain-Python engine produces the verdict. The cookbook's README calls it "the wrong tool for standard single-category detection like CSAM or violence". For that kind of detection, the README says that dedicated classifiers are the right choice.